Asking engineers to paste their terminal conversations into a shared folder worked for about a month at a drone-mapping company. The developer in charge now wants those Claude Code conversations, along with desktop Cowork work, collected without anyone copying text.

The Compliance API's local session endpoints fit. They return Cowork, Claude Code and other sessions that users run on their machines or in Claude add-ins while signed in with their Claude Enterprise account. The collector authenticates with a Compliance Access Key carrying `read:compliance_user_data`. The endpoints are stable for Cowork, Claude Code and Claude for Microsoft 365 sessions; coverage of Claude Science, Claude in Chrome and the add-ins for Google Docs, Google Sheets and Google Slides is in beta.

A local transcript carries user prompts, assistant responses, and tool calls and results. It shows what Claude was asked to do and what it returned, not what occurred on the device.